**Team-wide access or a one-time grant in Claude Code**

Who needs the extra directory decides how to grant it. When every developer on the `api` package also edits `shared`, the grant should travel with the repository, so `additionalDirectories` goes into the committed `.claude/settings.json`. When one developer wants a private set of directories, or needs a folder just once, Claude Code offers two options: `.claude/settings.local.json`, or the `--add-dir` flag at launch, as in `claude --add-dir ../shared`.